Someone who wants to look through the Meta Ad Library, or other ad libraries, from inside a Claude session can do so with a plugin from the Claude marketplace. That plugin is built by the company Markifact and is listed under the name Ad Library by Markifact. Its stated job is to bring ad library search into Claude.